**Scope in Claude Code settings**

Every Claude Code setting has a scope, which lists the files the key may be placed in. The labels map to locations as follows.

| Scope | Location |
| :- | :- |
| `User` | `~/.claude/settings.json` |
| `Project` | `.claude/settings.json` |
| `Local` | `.claude/settings.local.json` |
| `Managed` | what your organization deploys |
| `Any file` | all four of the above |
| `Global config` | `~/.claude.json` |

A handful of keys show how much the scopes differ. The broadest case is `env`, which sets environment variables for every session and for the subprocesses a session starts. Its scope is `Any file`, so a developer, a repository or an administrator can supply it.

`footerLinksRegexes` is narrower. It turns issue or review IDs in output into clickable links below the input box, and it belongs only in user or managed settings. The project and local files are not places for it.

Narrower still is `disableSideloadFlags`, which rejects the CLI flags that sideload plugins, subagents and MCP servers. Managed settings are its only home.

`externalEditorContext` sits outside the four settings files altogether. This key shows Claude's last response as comments when you press Ctrl+G to edit, and as a `Global config` key it is kept in `~/.claude.json`.

Scope describes where a key may be written, which is not always the same as where it is enforced. `forceLoginOrgUUID` pins claude.ai logins to your organization and carries the `Any file` scope, yet only managed settings enforce it. An administrator who wants the pin enforced deploys it through managed settings.